Price comparisons for a used-camera marketplace combine web lookups with calculations, all driven from a Go service on the Claude API. Some calculation results arrive with an exit code but nothing readable as output, and the developer has been logging those as crashes.

Such a result may simply be encrypted. When another tool in the request lists code execution in its `AllowedCallers`, as `web_search_20260209` and later do by default, the Anthropic Go SDK can return a `CodeExecutionToolResultBlock`. Switch on `b.Content.Type`. `"code_execution_result"` offers readable `Stdout` and `ReturnCode`. `"encrypted_code_execution_result"` has no readable stdout, though `ReturnCode` and `Stderr` are still available. Only the remaining types are errors, reported in `b.Content.ErrorCode`.

```go
for _, block := range response.Content {
    switch b := block.AsAny().(type) {
    case anthropic.CodeExecutionToolResultBlock:
        switch b.Content.Type {
        case "code_execution_result":
            fmt.Println(b.Content.Stdout, b.Content.ReturnCode)
        case "encrypted_code_execution_result":
            fmt.Println("exit:", b.Content.ReturnCode, "stderr:", b.Content.Stderr)
        default:
            fmt.Println("error:", b.Content.ErrorCode)
        }
    }
}
```